**Anthropic cookie categories**

Necessary cookies, Analytics cookies and Marketing cookies are the three groups into which Anthropic sorts the cookies used on its websites. The Anthropic Privacy Center publishes a table for each group, giving every cookie's name, purpose, domain, first- or third-party origin and lifespan. Those tables may be updated from time to time. Anthropic's Cookie Policy is the place to look for more information on how and why the company uses cookies.